Expect charges when you have agent sessions on a self-hosted Claude Managed Agents server checked for risky behavior. Your organization pays for these risk detection checks, since every review is a model call that is routed through your inference provider. The model that receives those calls and performs the reviews is Claude Haiku 5.5.